Claude for Google Workspace, the add-on that puts Claude into Google Docs, Sheets, and Slides, is covered by enterprise controls on Enterprise plans. In its October 6, 2026 public beta announcement, Anthropic named the Compliance API, customer-managed encryption keys (CMEK), and OpenTelemetry audit export as examples of controls that apply to the add-on too.